**Support thread: "Did our job ever fetch that report?"**

**Question.** Our Python job asks Claude to build a report with the code execution tool, then saves it through the Files API:

```python
file_content = client.files.download(file_id)
file_content.write_to_file("downloaded_file.txt")
```

We read `file_id` from the `bash_code_execution_tool_result` block in the Messages response that created the file. One report never reached our disk. Retrying gives a 404, yet the file is in our list results. Can we tell whether the first download ran?

**Answer.** The code and the origin of the ID are correct. Check the file's `expires_at` timestamp first. Once a file passes it, `GET /v1/files/{file_id}/content` returns 404 and any Messages request referencing the file fails before inference. The metadata at `GET /v1/files/{file_id}` remains readable for up to 30 days, and list responses keep including the file during that time. Being listed therefore does not mean being usable, and your job should compare `expires_at` with the current time.

Where a record of the download would be depends on your platform:

- On Claude Platform on AWS, look at AWS CloudTrail data events.
- On Claude Models on Google Cloud (Anthropic managed), look at Data Access logs in Cloud Audit Logs. These can miss Claude Console actions, and the Compliance API's Activity Feed covers those.
- For the Claude Console, a CLI sign-in or a Developer API key, the Activity Feed records content downloads.

Each of these has to be turned on. If the Compliance API was off when the job ran, the Activity Feed has no entry, and it cannot be recovered later. Enable it before you depend on it.